**AI CRM by MakeBox**

AI CRM by MakeBox is a plugin listed in the Claude marketplace, at claude.com/marketplace/plugins/ai-crm-by-makebox. Its listing describes it in one line: "Work with an authorized CRM location through MakeBox MCP." CRM stands for customer relationship management, and MCP for Model Context Protocol. The plugin comes with a connector named Makebox Crm and with components such as ai-crm-overview, ai-crm-setup and ai-crm-operator. The listing offers an "Add to Claude" link.